**The `mcp-tunnels-2026-06-22` beta header**

`anthropic-beta: mcp-tunnels-2026-06-22` is the header required by the Claude API's Tunnels API, the research-preview API for MCP tunnels. The requirement covers the Tunnels API as a whole, including Get Tunnel (`GET /v1/tunnels/{tunnel_id}`), which fetches a tunnel by ID. As a research preview, that API may change without a deprecation period. In curl, the header is added with this option:

```bash
-H 'anthropic-beta: mcp-tunnels-2026-06-22'
```